**Collector exposure for Cowork cloud sessions**

The OpenTelemetry collector for Cowork monitoring (Team and Enterprise plans) must be reachable from the public internet to receive events from Cowork sessions that run in the cloud, because Anthropic's servers send those events. Since the collector is exposed, configure it to require authentication. Use a credential that can only send events, and enter it as a header in the **OTLP headers** field in **Organization settings > Data and privacy**, in a form such as:

```
Authorization=Bearer your-token
```